**A request that works fine on the Messages API got a validation error once I put it in a batch. What are the usual suspects?**

The Message Batches API takes almost any request that the Messages API takes, so the list to check is short. Each of these returns a validation error in a batched request:

- `stream: true`
- `speed` (Fast mode)
- `fallbacks` (server-side fallback)
- `max_tokens: 0` (cache pre-warming)
- `status` on a `tool_result` block (Async tools)
- the `wait_20261101` tool (Async tools)
- `server_timeout_minutes` (Server timeout, beta)

Remove whichever of these your request contains. For `max_tokens`, set a value of at least `1`.